Suppose one machine hosts a Model Context Protocol (MCP) server along with other services. If self-hosted Claude Managed Agents allows that machine by hostname alone, every port on it becomes a possible target for whoever is able to save an agent. The fix is to write the port after the hostname, as in `mcp.example.com:443`, in the host's `mcp.allowed_hostnames` entry in the settings file:

```yaml
mcp:
  allowed_hostnames:
    - mcp.example.com:443
```